The `instructions` string of a Claude Code channel server is delivered to Claude as context when the server connects. It should tell Claude what events to expect, whether to reply, and how to route replies if it should. A one-way webhook channel written in TypeScript might pass this option to the MCP SDK's `Server` constructor:

```ts
instructions: 'Events from the webhook channel arrive as <channel source="webhook" ...>. They are one-way: read them and act, no reply expected.',
```

Channels are in research preview, and Team and Enterprise organizations must explicitly enable them.